**PowerShell's delete check on Windows**

PowerShell's delete check in Claude Code on Windows was widened in version 2.1.359, released January 5, 2027. After the change, it also blocked `Remove-Item` when the target was `$HOME`, `$env:USERPROFILE` or one of the variables for system folders. The release listed this change for Windows specifically.